**Q: If we run the vendor's AI addendum through vendor-ai-review, that covers the DPA too and we can skip reviewing it, right?**

No. According to the vendor-ai-review skill in the ai-governance-legal plugin of anthropics/claude-for-legal, when a DPA is already in place the vendor AI terms review complements it and is not a substitute. The two documents cover different ground: the DPA governs data protection obligations, while the AI terms govern model-specific rights and risks. For that reason the skill says "Both need to be reviewed." It also handles the situation where a DPA exists but no AI addendum does, telling Claude to run an AI addendum gap check in that case.